## In-app sign-in when the organization sign-in ends or changes

The in-app Google, Workforce Identity, or Entra ID sign-in in Claude Code depends on the developer's sign-in to the organization whose Enterprise Admin Console settings apply. When the organization sign-in ends, Claude Code deletes the in-app sign-in without revoking it. It does the same when `claude auth login` signs in another Claude account or another organization. If the same Claude account signs in to the same organization again, the in-app sign-in stays.